`client.Messages` and `client.Beta.Messages` are separate namespaces in the Claude API Go SDK, and each streaming style uses its own. Plain streaming calls `client.Messages.NewStreaming` with an `anthropic.MessageNewParams`, neither of which is beta. Streaming with the tool runner calls `client.Beta.Messages.NewToolRunnerStreaming`, and its request is the beta type `BetaMessageNewParams`.

```go
// params is an anthropic.MessageNewParams
stream := client.Messages.NewStreaming(ctx, params)

// betaParams is a BetaMessageNewParams
runner := client.Beta.Messages.NewToolRunnerStreaming(tools, anthropic.BetaToolRunnerParams{BetaMessageNewParams: betaParams, MaxIterations: 5})
```